**Q: We have a big library of prompts tuned for Claude Fable 5. Do we need to rewrite them all before switching to Claude Fable 5.1?**

No. Prompts that you wrote for Claude Fable 5 should perform well on Claude Fable 5.1 without changes. A handful of behavioral differences can still call for small adjustments, so run your workload and react to what you observe. Areas to watch include the effort level (latency or cost higher than the task warrants), progress updates (little or no text between tool calls), tool-call batching (one tool call per turn in agent loops), and chat formatting (replies with less structure than the content needs). If none of those symptoms appear, your existing prompts can stay as they are.